StockPilot's weekly-report skill, kept in Anthropic's anthropics/cwc-workshops repository, specifies where the inventory report's data comes from. Stockouts and low stock are taken from the latest-date rows of `/mnt/user/data/stock_levels.csv`, joined with `/mnt/user/data/products.csv`. Open purchase orders have a different origin, the file `/mnt/user/sinks/purchase_orders.jsonl`.